`next_page_token` should always be iterated until it is exhausted, according to the phone reference in the partner-built Zoom plugin for Claude (anthropics/knowledge-work-plugins). The advice addresses cases where `/phone/users` or Zoom Phone call list endpoints appear to miss records. The reference adds two more steps: keep query filters stable between page requests, and add deduplication plus page-audit logging to detect loops or repeated pages.